Anneke, a research programmer, logged in to AWS, switched Claude Code over to her lab's AWS-billed service, and got an error about a missing workspace. She had assumed that her AWS login already told the service where she belonged.

On Claude Platform on AWS, the Anthropic-operated Claude API with AWS authentication, AWS credentials do not imply a workspace. Every request must include the workspace ID, which Claude Code takes from `ANTHROPIC_AWS_WORKSPACE_ID` and sends as the `anthropic-workspace-id` header. A missing-workspace error likely means that this variable is unset or empty.

Anneke finds the ID in her Claude Platform on AWS setup and exports it before starting Claude Code, replacing the example value with her own:

```bash
export ANTHROPIC_AWS_WORKSPACE_ID=wrkspc_01ABCDEFGHIJKLMN
claude
```

Once the session opens, `/status` lists the `Workspace ID` that is configured.